**`ComputerKeyInput` (Claude Messages API)**

`ComputerKeyInput` is the input object for the computer toolset's `key` action in the Claude Messages API. It presses a key or key combination on the keyboard. The `text` string gives the key or combination to press. The optional, nullable `repeat` number sets how many times to repeat the press. Its default is 1, its minimum is 1 and its maximum is 100.

```json
{"text": "Down", "repeat": 5}
```